**Which Qonto MCP Tool Fits the Task? A Guide to Teams, Cards, and Requests**

Qonto MCP links a Qonto business account to Claude. The questions below sort some of the tools named in its Claude marketplace listing by the kind of task their names describe.

**Is the task about people and teams?** The listing names `create_team` and `create_membership` for creating a team or a membership, and `get_authenticated_membership` for getting the authenticated membership.

**Is it about a card itself?** Look to `create_card` for a new card, `change_card_status` for a status change, and `get_card_iframe_url` for a card's iframe URL.

**Is it about asking for something?** Two listed tools create requests: `create_card_request` for a card and `create_multi_transfer_request` for multiple transfers. A user weighing `create_card` against `create_card_request` should note that these are two distinct tools.

**Is it about answering a request?** The listing names `approve_request` and `decline_request`.

**Is it about an attachment?** The plugin offers `get_attachment`.

**Is it about looking through account activity?** Once Qonto MCP is connected, Claude can browse the user's transactions, statements, and bank accounts in Qonto.